**Does the PowerPoint add-in come with its own separate usage allowance?**

No. Your use of Claude for PowerPoint is associated with your existing Claude account, and it is subject to the same usage limits as that account. Building decks, editing slides, and creating charts through the add-in therefore fall under the limits you already have. Claude for PowerPoint is generally available on Pro, Max, Team, and Enterprise plans, and you sign in to the add-in with your Claude account after activating it in PowerPoint.